**The `thread_not_found` error code**

`thread_not_found` is what the Claude Messages API reports when it can't continue a message thread (beta), a conversation it was holding on the server. The continue request returns HTTP 404 with `error.details.error_code: "thread_not_found"`, and the error doesn't say why. Read `error_code` before handling a 404 as a thread problem, since a request naming an unknown model also gets a 404 and that one is not a thread error.